**What's a "storage destination" in the Claude Console, and where do I add one for my S3 bucket?**

A storage destination is the record that the Claude Console keeps of your bucket for customer-owned storage, the Enterprise Frontier Safeguards (beta) feature that stores Sealed Safety Data in your own cloud account. To connect an Amazon S3 bucket:

1. Open the Data retention page at https://platform.claude.com/data-controls/retention.
2. At the top, choose **Organization**.
3. Find **Storage destinations** and click **Connect storage**.

If you began the dialog earlier and left it unfinished, click **Finish setup** in the last step instead.